`compartment_id` is a read-only String attribute of `anthropic_beta_workspace`, a resource in the Anthropic Terraform provider. It identifies the Workspace's encryption compartment. Its use depends on the cloud. When you configure an AWS KMS customer-managed encryption key (CMEK) that isn't bound to a user profile, you reference the value in the KMS key-policy condition so that the key is scoped to this compartment. On GCP and Azure, Anthropic enforces the compartment binding automatically, and the key configuration doesn't need the value.